linkedin-sales-navigator is one of two components in Khalid Saidi's Sales Navigator Guide plugin on the Claude marketplace. Its description tells Claude to explain LinkedIn Sales Navigator using the author's paraphrased notes on the product's public help articles, notes dated 2026-11-05. It also tells Claude to help the user in three ways: planning prospecting, interpreting results that the user shares, and drafting outreach. The plugin is an independent guide and is not affiliated with LinkedIn.